**We just got set up with Claude Platform on AWS. I assume I use the Bedrock package in the Go SDK, since it's all AWS?**

No, Claude Platform on AWS has its own package in the Anthropic Go SDK, separate from `bedrock`, and it's available in beta. Import it under the alias `anthropicaws`:

```go
import anthropicaws "github.com/anthropics/anthropic-sdk-go/v2/aws"
```

Construct the client by calling `anthropicaws.NewClient(ctx, cfg)`, where `ctx` is a context and `cfg` is an `anthropicaws.ClientConfig` value.

The client also takes a workspace ID, which you can provide in either of two ways. Set the `WorkspaceID` field on the `anthropicaws.ClientConfig`, or set the `ANTHROPIC_AWS_WORKSPACE_ID` environment variable.